Claude Code Projects lets you work hands-off: send a batch of tasks to the project conversation, tell Claude to start without asking you to confirm, and walk away while its threads run. You can also ask Claude to put part of the work on a schedule as a cloud scheduled task. Projects is available in public beta on Pro, Max, Ultra, Team, and Enterprise plans.